An assistant corporate secretary tries to open a new client file and wants to know whether something is broken when nothing gets created. The `matter-workspace` skill in Anthropic's claude-for-legal corporate-legal plugin tells Claude to begin by reading `~/.claude/plugins/config/claude-for-legal/corporate-legal/CLAUDE.md` and checking its `## Matter workspaces` section. When `Enabled` is `✗`, the skill does not run, and Claude is told not to raise an error, because the disabled state is the expected one for in-house users. Claude instead explains that the practice is configured as in-house with one client and that the plugin uses practice-level context automatically. If he really works across several clients, Claude suggests re-running setup and choosing a private-practice setting:

```
/corporate-legal:cold-start-interview --redo
```

Otherwise, Claude's message says, he doesn't need `/matter-workspace` at all.